Someone renamed `lights.py` in a home-automation hub last week, and the hub's assistant still gets asked about the old name. The developer's Python code returns an empty string whenever it can't open a path, which looks exactly like a blank file.

The assistant is `claude-sonnet-5-6`, working through Claude Platform's text editor tool, named `str_replace_based_edit_tool` (type `text_editor_20250728`, for Claude 4 and later models). The hub's own code carries out each command, so it also reports failures. When Claude attempts to view or modify a file that doesn't exist, the application returns a `tool_result`, the block that answers a tool call, with an appropriate message and the error flag set:

```json
{
  "role": "user",
  "content": [
    {
      "type": "tool_result",
      "tool_use_id": "toolu_01A09q90qw90lq917835lq9",
      "content": "Error: File not found",
      "is_error": true
    }
  ]
}
```

The `tool_use_id` must be the ID of the call that named the missing file.